`{"action": "allow"}` is the allow verdict in Inference hooks, a Claude Enterprise-only feature in which Anthropic asks your AI security server to rule on governed requests. The server sends it as a JSON body with HTTP status 200.

```json
{"action": "allow"}
```

A starter server that returns this for everything accepts any request, signed or not. Put signature verification in place before you enforce.